A mobile developer's app asks newcomers a long series of questions about their background, and he wants to know whether having an AI model read all the answers together could bring more people back the following day. Juno, an AI health assistant for people with chronic illness, reported such an effect. Its onboarding runs to about 50 slides of personal history. According to Anthropic's case study of Juno, next-day retention rose by 10% once Claude Opus could take in that full onboarding in one pass through its large context window, the amount of material a model can take in at once. The increase was measured across 4,000 users. It came from Juno's move from Claude Sonnet to Claude Opus, the same change that lifted first-conversation conversion by 3 to 4%.